**Q: Which Bedrock endpoint type is meant for data residency with Claude, and what does it add to the bill?**

Use a regional endpoint. In Claude in Amazon Bedrock (the `bedrock-mantle` endpoint), a regional endpoint resolves to the single AWS region you specify, and it exists for data-residency requirements. Regional endpoints are priced 10 percent above global endpoints, which route across all available regions and carry no premium.

If your boundary is a geography and not one region, use an inference profile, which routes requests across multiple regions within that geography. The four profiles are US, EU, JP, and AU. Regions marked In-region only, such as `us-east-1` and `eu-west-1`, support direct single-region routing without any inference profile.